A cloud architect at a bank is told that because the company already runs on one cloud provider, its AI agents must be built there too. She wonders whether picking where the servers and data live really settles where the agents run.

Justin Spratt of Quantium, an AI and data analytics company headquartered in Australia, addressed this assumption in a Claude Enterprise customer Q&A with Anthropic. In his words, "The thing most enterprises don't realize yet is that the agent layer doesn't technically have to be tethered to the infrastructure layer." Enterprises treat the two as a single decision, he said, and it isn't one. He also observed that enterprises default to whatever cloud they are already in. On Spratt's view, the architect has two questions to answer: which infrastructure to use, and where to build the agents.